Mounting, in Claude Managed Agents (beta), is the step that places an uploaded file in a session's sandbox, under `/mnt/session/uploads/`. What the agent receives is a read-only copy. It can read a mounted `schema.xml`, for instance, but it cannot modify the file that was originally uploaded. If the work calls for a changed version of the schema, the agent writes that version to a new path within the sandbox.